Putting the right model IDs in the wrong fields produces a `400 invalid_request_error`. These Claude Messages API fields are invalid, because they make Claude Opus 5.6 the working model (executor) and Claude Sonnet 5.6 the consulted model (advisor):

```json
{
  "model": "claude-opus-5-6",
  "tools": [
    {
      "type": "advisor_20260301",
      "name": "advisor",
      "model": "claude-sonnet-5-6"
    }
  ]
}
```

The fix is to exchange them: `claude-sonnet-5-6` at the top level and `claude-opus-5-6` inside the tool. That direction is a valid pair for the beta advisor tool, whose tool type is `advisor_20260301`.